**Q: Our Linux workstation has NVIDIA cards. If I connect it to Claude Science over SSH, can the analysis code use them?**

Yes, provided your Claude desktop app is version 19.9903 or later. From that version on, Claude Science code can use the NVIDIA GPUs of a Linux machine that you connected over SSH.

Two situations call for a different approach: the machine is a cluster, or the code can't reach the GPU. In either one, ask Claude to do the GPU work with plain SSH commands. Those shell commands run as you and without a sandbox, so they can change or delete anything your account can on that machine.